An internal playground at a toy company has two sliders for wording variety and always submits both positions, touched or not. Calls to Claude Haiku 4.5 on Claude API version `2023-06-01` fail with a 400 error even when the sliders stay at their starting points.

The conflict is the pair itself. A request that has both `temperature` and `top_p` returns a 400 error, even at the defaults. The rule covers Claude 4.7 and later models, Claude Mythos Preview, and Claude Opus 4.6, Sonnet 4.6, Opus 4.5 and Haiku 4.5.

The playground should send at most one of the two. Where `top_k` is accepted, it can join either one, as on Claude Haiku 4.5 without thinking:

```json
{"top_p": 0.9, "top_k": 20}
```

API version `2026-10-21` accepts none of these three parameters.